**The runner can clone it, but Claude can't add it**

An operator of a Claude Code self-hosted environment (public beta, Team and Enterprise plans) may see Claude fail to add a github.com repository to a channel session although cloning works fine from the runner. Changing the runner's git credentials is the wrong place to look. The permission that matters is configured on GitHub and in the Claude organization, and it belongs to the Claude Tag channel, so confirm that the channel has been given access to that repository.